Before approving anything, the tech leads on Gabriel's mobile team scroll through the automated review to see whether a serious problem is still open. He would like the sign-off rules to check that themselves.

Claude Approvals (public beta, Team and Enterprise plans) includes a prebuilt classifier for it. A classifier answers a question about a change for an approval rule, and `claude/code_review` tells a rule whether Code Review passed. It gives one of two answers:

| Answer | When |
| :- | :- |
| `pass` | A review finished with no Important finding open |
| `fail` | A review finished with an Important finding open |

Gabriel writes the name in a rule's condition in `.claude/approvals.yml`:

```yaml
if: "claude/code_review = pass"
```

That condition is true while the answer is `pass`. Both answers describe a finished review, and what separates them is whether an Important finding remains open.